Emergent's multi-agent orchestration divides development work among different instances of Claude, each with a specialized task. As Anthropic's case study describes it, one instance manages frontend work, another handles backend logic, a third focuses on testing and a fourth manages deployment. Multi-agent orchestration is one of the five core functions that Claude powers in Emergent's platform for building applications.